# The CAISey example in Claude for Financial Advisors onboarding

Claude for Financial Advisors is an Anthropic plugin of ready-to-run workflows for Claude Cowork that draw live data from a firm's tools through third-party connectors. One of its files, `providers/cais/new-advisor-example.md`, governs a single moment in onboarding: after CAIS has been connected, when a new advisor is shown an example of what CAISey, CAIS's assistant, can answer. The example belongs to onboarding alone, and a read of CAIS never shows it.

The example is an education question. CAISey answers it from CAIS IQ, which is CAIS's education content. No client is named in the question, so no client data is needed to answer it.

The wording is fixed. The rules tell Claude to send this question word for word through the `ask_caisey` tool:

> What is an interval fund, and how do its repurchase windows work?

The call is made with no `session_id`. Leaving that value out is what makes the question open a thread of its own.

Two limits on the request complete the rule. First, the question names no household, so it carries no identity request; on that point the file refers to "The questions" in `ask-caisey.md`. Second, Claude is told to ask the question once and to ask nothing after it. CAISey offers follow-up topics, and under these rules those topics are left unasked. The demonstration therefore consists of one fixed question on an educational subject, sent one time, in a new thread.